The address `api.pagespool.com` is the one that "Pagespool for FontForge" connects to. Pagespool for FontForge is one of two parts bundled in a Claude plugin for making bubble letters, and the second part is called `bubble-letter-generator`. The plugin that contains both of them appears in the Claude marketplace under the name Bubble Letter Generator.